An energy-monitoring firm deploys through Argo CD in one cluster and plain manifests in another. Both host a retired link between Claude and a sensor database, and the engineer needs to remove each.

For an old install of an MCP tunnel marked "This is a beta tunnel" in Claude Enterprise, both cases leave out `helm uninstall`. On Argo CD, he turns off automated sync first. Then he runs these commands with the old install's own name (`mcp-tunnel` by default):

```bash
kubectl -n mcp-tunnel scale deployment/mcp-tunnel --replicas=0
kubectl -n mcp-tunnel wait --for=delete pod --timeout=330s \
  -l app.kubernetes.io/instance=mcp-tunnel,app.kubernetes.io/component=gateway
```

Once the pods are gone, the final step differs. On Argo CD, he deletes this install's Application. With `kubectl apply`, he deletes the resources in this install's manifests from the cluster.